**`truncated` on a Compliance API local session**

`truncated` is a boolean on the Claude Compliance API local session object, with a default of false. It is true when the session has more inference calls than the service can return for one session, a limit of 100,000. The messages endpoint then returns only the session's earliest calls, up to that many, and ends before the session does. In addition, `updated_at` (the last-call timestamp) becomes a lower bound and can differ between the list and retrieve endpoints.